A Claude Platform workspace can stay on Anthropic-managed storage and still gain extra control over its data in two ways: a customer-managed key, and switching Anthropic Human Review off. That setup is Enterprise Data Controls. When Sealed Safety Data goes to storage owned by the customer instead, the arrangement qualifies as Zero Data Retention and is called Enterprise Frontier Safeguards (EFS), a beta offering. Storage location is the chief distinction between the two.